**Q: Claude Code in tmux under Ghostty. I get a notification when its pane is on screen, but never when I've flipped to another tmux window. Did I misconfigure something?**

No, that is how the setup behaves. With `set -g allow-passthrough on` in `~/.tmux.conf` and Claude Code restarted afterward, notifications travel from a visible pane to Ghostty, Kitty, or iTerm2. A pane in a window you aren't viewing sends none under that configuration. Older software needs a different step. If Claude Code is earlier than v2.1.326, or tmux is older than 3.3 (which lacks `allow-passthrough`), set `preferredNotifChannel` to `"iterm2"`, `"kitty"`, or `"ghostty"`, whichever matches your terminal:

```json
{
  "preferredNotifChannel": "ghostty"
}
```